**Q: My Python `ClaudeSDKClient` block has already closed. I have a list of saved checkpoints. How do I restore one now?**

Resume the session with a new client. During the original Claude Agent SDK run, read `session_id` from the `ResultMessage`. Then open a second `ClaudeSDKClient` with `resume=session_id`, enabling file checkpointing on it as well. Send an empty prompt, which opens the connection, and call `rewind_files()` from inside the `receive_response()` loop before breaking. Here `checkpoints` is your list, and each entry's `id` holds the UUID of a prompt that started a turn:

```python
target = checkpoints[0]  # Pick any checkpoint
async with ClaudeSDKClient(
    ClaudeAgentOptions(enable_file_checkpointing=True, resume=session_id)
) as client:
    await client.query("")  # Empty prompt to open the connection
    async for message in client.receive_response():
        await client.rewind_files(target.id)
        break
```